**We cleaned a leaked credential out of the tool definitions for new Claude chats. Old chats still send the pinned version so their reasoning survives. Good compromise?**

No. Pinning `system` and `tools` per conversation protects preserved thinking, but it never justifies continuing to send a secret, injected text or personal data that must be deleted. Remove the credential from `system` and `tools` in the running conversations too.

Then delete all of those conversations' `thinking` and `redacted_thinking` blocks. Any block can repeat the text, and you can't read or edit what is inside. Setting `prefix_mismatch_behavior` to `"drop_block"` doesn't substitute for this, because the blocks would remain in your stored history. The earlier reasoning is lost, and that is the intended trade.